# Shipped files, generated files and official docs in launch-your-agent

Someone working with launch-your-agent, the Claude Code skill in Anthropic's repository `anthropics/launch-your-agent` for building on Claude Managed Agents (CMA), meets three kinds of material. They differ in where they come from and what they are for.

**Background that ships with the repository.** These files describe CMA or show examples. `cma-primitives.md` inventories the CMA primitives (the building blocks) and their limits, drawing on the public docs. `interview-to-config.md` explains how the answers given in the skill's interview map to those primitives. `examples-bank.md` gathers sourced example agents and production proof points. The `ui/` directory holds an example overview page and an example build sheet.

**Output that belongs to the user's own agent.** Running the skill leaves the user with a `my-agent/` folder. It contains:

- the build sheet
- the exact API payloads
- a resumable launch script
- an eval scaffold
- an overview page
- NEXT-DIRECTIONS.md, which lays out v1/v2

Two items appear in both groups. The overview page and build sheet in `ui/` are examples, whereas the ones in `my-agent/` are what the user walks away with after a build.

**The authority on the API.** Neither group above holds that role. The README assigns it to the CMA documentation, which it calls the source of truth for the API and locates at https://platform.claude.com/docs/en/managed-agents/overview. A question about how the API works therefore goes to that documentation, and a question about which payloads one particular build used goes to `my-agent/`.